An engineer at an online furniture store notices that his company's directions and a shopper's message both reach the support agent's language model as text. He wonders how to help the model tell which words come from the company and which come from a stranger.

The technique for this in Anthropic's guide "Zero Trust for AI agents" is spotlighting. It uses a known input schema, established earlier, to help the LLM distinguish system instructions from user input, and it treats the user input as less trustworthy. The guide describes spotlighting techniques as clearly delimiting untrusted content.

Order matters for his plan. Defining expected schemas belongs to the guide's Foundation tier, its minimum level, while spotlighting arrives at the Advanced tier and relies on that schema. There it is one of multiple detection methods run in sequence, alongside AI-based classifiers trained on adversarial examples.